Restating what is printed on the student materials, when naming it would do, is the most frequent way an English language arts teacher plan overruns its length budget of roughly 1,200 words (the 3-page cap). An entry such as "First read (annotation guide), Central-idea organizer, Summary" shows the naming style that is wanted. The ELA reference of Anthropic's `k12-lesson-differentiation` skill locates this most common overrun in the plan's Worksheet tasks line.